A used-car marketplace wants its chat assistant to estimate insurance costs, and the developer is unsure which details to collect and how to describe them to Claude.

Anthropic's customer support example for the Claude API offers a starting point: a client-side tool, meaning one that Claude requests and the application runs, called `get_quote`. Its description states that the returned value is a monthly premium. It takes five parameters, all required. `make` and `model` are strings, while `year`, `mileage` and `driver_age` are integers. In Python:

```python
{
    "name": "get_quote",
    "description": "Calculate the insurance quote based on user input. Returned value is per month premium.",
    "input_schema": {
        "type": "object",
        "properties": {
            "make": {"type": "string", "description": "The make of the vehicle."},
            "model": {"type": "string", "description": "The model of the vehicle."},
            "year": {"type": "integer", "description": "The year the vehicle was manufactured."},
            "mileage": {"type": "integer", "description": "The mileage on the vehicle."},
            "driver_age": {"type": "integer", "description": "The age of the primary driver."},
        },
        "required": ["make", "model", "year", "mileage", "driver_age"],
    },
}
```